A customer support lead at a small software company already uses Claude for much of her daily writing and wonders whether her team's support tickets could be handled from the same place. She wants to know where such an add-on would be found and how to get it.

One answer is Unthread, which appears in the plugins section of the Claude marketplace at claude.com/marketplace/plugins/unthread. Its tagline there reads "Manage and automate your support tickets", which matches what she is looking for. To get it, she opens that listing and uses the "Add to Claude" link, which opens in a new tab. The same page also lists the plugin's tools, so she can see what it exposes before adding it.